**Q: We use Claude Code through Vertex, yet I see it contacting downloads.claude.ai. What is it fetching, and can I stop it?**

One thing it loads from there is model settings. Claude Code 2.1.311, released October 26, 2026, began reading model settings from a signed file hosted on downloads.claude.ai. The change covered four platforms: Bedrock, Mantle, Vertex and Foundry, so a Vertex setup like yours is included. You can opt out with an environment variable:

```bash
export CLAUDE_CODE_MODEL_CATALOG=off
```

With `CLAUDE_CODE_MODEL_CATALOG` set to `off`, Claude Code doesn't load model settings from that signed file. The same switch works on Bedrock, Mantle and Foundry.